Dust saw the share of its code written by AI rise from roughly 30% in early 2025 to between 60% and 90% when Anthropic's case study was written, with the figure depending on the engineer. The transition happened in weeks instead of months. CTO Stanislas Polu said: "The role of an engineer at Dust is evolving from writing code to directing, reviewing, and orchestrating AI-generated output."